# Lesson: three ways to shape the `messages` array

In the Claude Messages API, and in the `params` of each request sent to the beta `POST /v1/messages/batches` endpoint, `messages` supplies the prior conversational turns. The model then generates the next Message.

## Alternate the turns

Every entry needs a `role` and `content`. Claude models are trained on alternating `user` and `assistant` turns:

```json
[
  {"role": "user", "content": "Hello there."},
  {"role": "assistant", "content": "Hi, I'm Claude. How can I help you?"},
  {"role": "user", "content": "Can you explain LLMs in plain English?"}
]
```

Consecutive `user` turns, or consecutive `assistant` turns, are merged into one turn. A single request can contain up to 100,000 messages.

## Choose a form for `content`

The value may be a string or an array of content blocks, each with a `type`. The string form abbreviates one `text` block, so these two messages are equivalent:

```json
{"role": "user", "content": "Hello, Claude"}
```

```json
{"role": "user", "content": [{"type": "text", "text": "Hello, Claude"}]}
```

## End on an assistant turn to prefill

When the last message has the `assistant` role, the response continues immediately from its content. This technique is called prefill, and it constrains part of the response:

```json
[
  {"role": "user", "content": "What's the Greek name for Sun? (A) Sol (B) Helios (C) Sun"},
  {"role": "assistant", "content": "The best answer is ("}
]
```

Prefill works only on models that support it. On the others, creating a message that ends with a partial `assistant` response returns a 400 error.